**Q: I'd like my MCP App to say "You canceled" when the user dismisses the download dialog in Claude, and show a different message for real failures. Which result field tells me that?**

None does. The result of `app.downloadFile` doesn't reveal which case occurred: Claude refused the request, the user canceled, Claude closed the **Download file** dialog, or Claude couldn't start the download. When `isError` is `true`, use a neutral message such as "The download didn't finish." While debugging, notice whether a dialog appeared. If none did, check the file types that Claude refuses. The blocked list covers programs, installers, shortcuts, and some script types, including `.exe`, `.bat`, `.js`, `.jar`, `.dmg`, and `.lnk`.